Tomasz writes his JSON messages by hand for a small editor plugin that talks to an AI tool provider. He wants the exact message that says "tell me whenever your available actions change."

The plugin acts as a Model Context Protocol (MCP) client, the component connected to an MCP server. Under protocol version 2026-07-28, it subscribes to tool list changes with a `subscriptions/listen` request:

```json
{
  "jsonrpc": "2.0",
  "id": 4,
  "method": "subscriptions/listen",
  "params": {
    "_meta": {
      "io.modelcontextprotocol/protocolVersion": "2026-07-28",
      "io.modelcontextprotocol/clientInfo": {
        "name": "example-client",
        "version": "1.0.0"
      },
      "io.modelcontextprotocol/clientCapabilities": {
        "elicitation": {}
      }
    },
    "notifications": {
      "toolsListChanged": true
    }
  }
}
```

The `_meta` block holds the standard per-request fields: protocol version, client identity and client capabilities. The `notifications` filter names the events wanted, here tool list changes. Tomasz substitutes his plugin's own name and version, and he should remember the `id`, because the server tags the stream's notifications with that value.